**Troubleshooting: features missing after moving from chat-only to the unified HIPAA configuration**

This entry applies to Claude Enterprise organizations that applied the unified HIPAA configuration from the chat-only one. An Owner makes each fix in Organization settings. Re-enabling a feature has no effect on whether the Business Associate Agreement (BAA) with Anthropic covers it.

**A connector's tools are Blocked.** Connectors whose terms no Owner accepted were turned off. Under Connectors, accept the terms and set tool permissions again, one connector at a time.

**GitHub is off although its terms were accepted.** The built-in GitHub integration turns off regardless. Restore it under Connectors.

**A desktop extension disappeared.** Extensions with unaccepted terms were removed from the allowlist. Add each one under Connectors > Desktop extension allowlist.

**Network egress is off.** It turns off unless an Owner accepted its terms, but the domain list survives. See Capabilities > Code execution, which also holds code execution and file creation.

**Desktop and workflow tools are gone.** Cowork (local mode) returns under Cowork, the Code tab in Claude Desktop under Claude Code > Desktop, dynamic workflows under Capabilities > Dynamic workflows, and Claude in Chrome on its own page. Skills, skill creation, and skill sharing are under Plugins & skills > Policy. Organization-distributed plugins must each be distributed again under Plugins.

**Approval options are off.** "Automatically approve" mode and "Always allow" for connector tools that make changes were turned off. Both are under Capabilities > Tool approvals.

**Remote Control is off.** It stays on only if it was already on and available to members, and only if cloud sessions stay on too. Cloud sessions and cloud scheduled tasks follow the same already-on rule, and unified Claude, which combines chat and Cowork, starts off.